**Q: We wrap Claude Code with the Agent SDK. Can a hook pause a tool call while our app gathers input, then carry on?**

That is what `"defer"` is for. It is a fourth `permissionDecision` value for `PreToolUse` hooks, alongside `"allow"`, `"deny"` and `"ask"`, and it is available in non-interactive mode with the `-p` flag. The hook exits 0 and prints:

```json
{
  "hookSpecificOutput": {
    "hookEventName": "PreToolUse",
    "permissionDecision": "defer"
  }
}
```

Claude Code then ends the turn with the tool call preserved. Your Agent SDK wrapper can collect the input it needs and resume afterward.